**A stack on Kubernetes with no issuer registered**

Take a team whose MCP tunnel stack will present tokens from its Kubernetes cluster, in an organization with no OIDC issuer registered for that cluster. Programmatic access needs one before it can be turned on, and the same holds for AWS IAM, Google Cloud, or GitHub Actions. Registration happens at `platform.claude.com/keys/workload-identity` in the Claude Console, on the **Issuers** tab. Claude Platform offers MCP tunnels in research preview.